**Three of our audit jobs read the same Access Transparency log. Could they all go through one shared cache so we make fewer Compliance API calls?**

Don't set it up that way. The transparency log endpoints under `/v1/compliance/transparency_log/` (in beta) allow caching only by the client that made the request. Every response has `private` in its `Cache-Control` header and carries `Vary: x-api-key`, and a shared cache should not sit in front of them. Let each job keep its own local cache, and have it follow the `Cache-Control` value on each response, because many of these responses are also marked `no-store` and must not be kept even by the requester.